A deployment bot has paused, waiting on a tool call it cannot finish alone. At that moment the operations app tries to inject a new rule, "no releases after 5 pm," and the request is refused. The same code works at other times.

The pause explains it. In Claude Managed Agents (beta), a session waiting on pending tool events goes idle with a `requires_action` stop reason. In that state, a `system.message` event, which adds system-level context on supported models, must trail a tool result event in the same request. Sent alone or with a `user.message`, it is rejected until the pending tool events are resolved.

In the Python SDK, put the tool result first and the `system.message` after it in one `events` list passed to `client.beta.sessions.events.send`, or resolve the pending events first. One exception exists: sessions with async tools can accept a `user.message` followed by a `system.message`.